When a Zoom Apps SDK capability fails silently or throws an error, a missing OAuth scope is a cause named by the Zoom plugin's zoom-apps-sdk skill. The remedy is to open the app in Zoom Marketplace, go to its Scopes tab and add the required scopes. That change has a consequence for people already using the Zoom App: whenever new scopes are added, the skill says, they have to authorize it again.